# How to escalate a Claude Tag federated agent access problem to Anthropic

Claude Tag's federated agent access connects Claude to a gateway, an AWS role, a Google Cloud identity, or an authorization server. Admins manage these connections on the **Federated agent access** page, under **Claude Tag** in the admin settings sidebar. Changing them needs an organization Owner, or an admin with full Claude Tag management permission.

When a connection fails, start with the entries in Claude Tag's federated agent access troubleshooting guide. If none of them resolves the problem, contact your Anthropic account team with a report built in these steps.

1. **Say who and where.** Give your organization name and the channel where the problem happened.
2. **Say when.** Give the time of the failing request, and state the time zone with it.
3. **Copy the error.** Include the error text that Claude reported, along with the HTTP status and the connection's name where the error shows one. An example is `injection failed` with HTTP 502, which Claude reports when AWS, Google Cloud, or an authorization server refuses its token.
4. **Add the record from your own system.** Each connection type has its own log evidence, such as a line from a gateway's log.
5. **Check the report for tokens.** Never send a token itself.

The last step costs the investigation nothing. Anthropic's logs record why a token was refused or not issued, and the time of the request together with the connection name is enough for Anthropic to find the entry.